A ferry operator's announcement writer calls Claude through Claude Platform on AWS. Its developer wired the test runner to that provider, then needed a second model call to rate each announcement. He copied a snippet written for the first-party Anthropic API, reasoning that scoring code sits outside the app.

A call that grades an output is a judge call, and it follows the same rule as the rest of the eval runner. All runner code uses the client class and model-ID format of the provider that the app calls. That provider may be the first-party Anthropic API, Claude Platform on AWS, Amazon Bedrock, Vertex AI or Foundry, and the entry point's code shows which. For this app, he replaces the snippet's client and model ID with the Claude Platform on AWS equivalents, matching the calls that generate the announcements.